# Runbook: a coding agent that runs overnight with no one watching

This runbook covers a Claude Managed Agents job, written with the Anthropic TypeScript SDK, that works on code while the team is offline. Managed Agents calls are made through `client.beta`.

## Agent definition

The job uses the minimal agent, created once during setup:

```typescript
const agent = await client.beta.agents.create({
  name: "Coding Assistant",
  model: "claude-opus-5-6",
  tools: [
    {
      type: "agent_toolset_20260401",
      default_config: { enabled: true, permission_policy: { type: "auto" } },
      configs: [
        { name: "web_fetch", enabled: false },
        { name: "web_search", enabled: false },
      ],
    },
  ],
});
```

This definition switches the agent toolset on, applies the `auto` permission policy and leaves both web tools disabled.

## Before the run

1. Read `default_config`. It supplies the default `enabled` and `permission_policy` values for the toolset.
2. Read `configs`. Each entry turns one named tool on or off.
3. Compare the web entries with the job description. Set `enabled: true` on `web_fetch` or `web_search` only if the job as described needs the web. A general-purpose or open-ended job keeps them off.

## During the run

With `permission_policy: { type: "auto" }`, a tool call can pause until it is approved. The application's loop that streams session events is what answers. Because nobody is monitoring this job, the loop must answer `deny`. Do not configure it to send `allow` to each paused call just to keep the run moving.

## The next morning

Open the session's trace at `https://platform.claude.com/workspaces/default/agents/sessions/${session.id}`. Log that address when the session starts so it is easy to find. If the job's API key lives outside the Default workspace, substitute the workspace ID for `default`.